The facebook-ads-audience-placements skill, part of the Claude marketplace plugin Facebook Ads Optimizer - Automations.app, analyzes three areas of Meta advertising: ad-set audiences, Advantage+ controls and placement breakdowns. Its listing sets two limits on that analysis. The skill does not propose sensitive targeting, and it does not change campaigns.